Organization settings determine whether members of a Claude Enterprise organization can use Skills, the folders of instructions, scripts, and resources that Claude loads for specialized tasks. An organization Owner needs to make sure that two things are enabled there, Code execution and Skills, before individual members get access. Team plans differ: the feature is enabled by default at the organization level.